**When one transparency log key takes over from another**

From a certain checkpoint onward, a different key may sign the checkpoints of an organization's Access Transparency transparency log (beta, Compliance API) in place of the previous key. If the change was planned, verifiers could already see the incoming key in the `log_keys` array of `GET /v1/compliance/transparency_log/keys` before its first signature, and the older keys stay there. Checkpoints stored earlier therefore continue to pass verification. This kind of cutover is a key rotation.